Step-by-step instructions for each phase of an earnings update, starting with how to collect the most recent earnings data, are kept in a single reference document in Anthropic's anthropics/financial-services repository on GitHub. The document ships with the earnings-reviewer agent plugin as part of its earnings-analysis skill. Its filename is `workflow.md`, and its heading reads "Detailed Workflow for Earnings Updates."